A greeting-card shop's Java console tool asks Claude for a birthday verse, and the developer expects a plain string back. What arrives is an object, and the verse has to be taken out of it.

In the Anthropic Java SDK, `client.messages().create(params)` returns a `com.anthropic.models.messages.Message`. Its text is held in content blocks, which are the pieces of the reply returned by `response.content()`. The tool streams over the blocks, reaches the text blocks through `block.text()`, and prints the text of each one:

```java
import com.anthropic.models.messages.Message;
import com.anthropic.models.messages.MessageCreateParams;

MessageCreateParams params = MessageCreateParams.builder()
    .model("claude-opus-5-6")
    .maxTokens(16000L)
    .addUserMessage("Write a four-line birthday verse for a keen gardener.")
    .build();

Message response = client.messages().create(params);
response.content().stream()
    .flatMap(block -> block.text().stream())
    .forEach(textBlock -> System.out.println(textBlock.text()));
```

Here `client` is an `AnthropicClient`, and `textBlock.text()` is the call that yields the words of the verse.